Claude Cowork should first be connected to the tools a person uses daily, such as email, calendar, documents or team chat, Anthropic recommends. Each connection widens what Claude can do without the user copying material in. Anthropic says Claude Fable 5 is good at deciding when a tool is worth using: once tools are connected, it notices when an answer sits in a calendar or a chat thread and retrieves it without waiting to be pointed there.